**Most value where the model is weakest**

A harness of solvers, verifiers and checks is expected to add the most where the underlying model is weakest. Following that reasoning, the Haiku tier receives the complete harness rather than a reduced one. The principle is the stated rationale for the Haiku configuration in `model_tier_defaults.md`, the tier-defaults file of math-olympiad, a competition-math skill with adversarial verification in Anthropic's anthropics/claude-plugins-official repository.